A finance coordinator at a nonprofit notices that Claude billing mail no longer reaches the accounts inbox. She asks the administrator whether something in the billing setup was edited.

Two activity types in the Claude Compliance API feed, `GET /v1/compliance/activities`, answer that. `billing_emails_updated` records that the organization's billing email recipients were updated. `billing_detail_updated` records that one of the organization's billing details was changed: a value was set or removed, or a change Anthropic proposed was accepted or declined. That second event does not include the value itself, so it shows that a detail changed but not what it was changed to. The administrator starts with the recipients:

```
GET /v1/compliance/activities?activity_types[]=billing_emails_updated
```